**Finding your way to the Code tab**

After installing, macOS users open Claude from Applications, Windows users from the Start menu, and users of the Linux beta from their application launcher. An Anthropic account sign-in comes next. At the top of the sidebar sits a set of tabs, which may show nothing but icons; resting the pointer on an icon displays its label. The one named **Code** opens Claude Code inside the Claude desktop app, available with a Pro, Max, Ultra, Team, or Enterprise subscription.